Lucía is writing an app for a garden center in which customers upload leaf photos and ask what is wrong with the plant. The uploads come in assorted file types, and she needs to know how to pass a picture to Claude and which files to accept.

The Claude API takes images in the request itself. According to the evaluation set of the Claude Cookbook guide "Retrieval augmented generation" (July 2, 2024, written for Claude 3-era models such as Claude 3 Haiku, which it described as having vision capabilities), images were sent base64-encoded as part of the API request. Base64 is a way of writing binary data as text. Four formats were supported: JPEG, PNG, GIF and WebP. Under those rules, Lucía's app would convert any other file type into one of the four, encode it in base64 and include it in the request.